**The one-time billing cross-check**

The billing cross-check compares an eval's aggregate with the provider's usage or billing records, once, where the provider exposes such records. It backs up the per-call check of the `model` field in each Claude API response. The concern behind both is silent substitution, in which a model other than the requested one serves the call. A score produced that way measures nothing, and the swap may not surface anywhere besides the response's `model` value.